**Q: I used to resume a conversation in a terminal and open its row in agent view at the same time. Claude Code refuses that now. Did something change?**

Yes, in v2.1.248. Before Claude Code v2.1.248, only the `already open in another running Claude session` refusal existed. A conversation resumed in a terminal didn't count as open, so opening its row in agent view started a second Claude Code process writing to the same conversation. From v2.1.248, that case is refused with "Can't open — this session is running in another terminal". Keep working in the terminal where the conversation is running, or exit that process and then open the row from agent view.